**I shared a Claude Science chat with a collaborator at another university. She says she can read it but none of the plots open. Did something break?**

Nothing broke. People outside your organization can read the messages of a shared Claude Science chat, but they can't open its figures, tables, or other files. The same limit applies to anyone you share with from an individual plan.

The interactive viewers for figures, tables, and protein structures in a shared chat are for teammates in the same Team or Enterprise organization, working on a computer. Claude Science also has a separate way to share one result by link: open it in your chat on a computer, select **Share** above it, and choose who can see it. Not every result has that button.